**We have one agent that works well for one team, and I'd like to spread it further. Would the Warp webinar with Anthropic cover that, or is it only about feedback?**

It covers both. The on-demand webinar "How Warp builds self improving agents on Claude" looks at three connected things: how to capture human feedback signals, how to turn those signals into skill updates, and how to expand agents from one-off helpers into systems that compound across an organization. Your situation falls under the topic listed as "From one-off to org-wide", which addresses how to take a single agent use case and turn it into a repeatable automation pattern across teams.